Managed Agents includes web fetch in its agent toolset, and the tool is on by default once that toolset is added. Two kinds of settings go on the toolset's `web_fetch` entry: domain lists, which take no paths, and `max_content_tokens`, which limits the size of fetched content. `max_uses`, `citations` and `cache_control` are not available for web fetch in this Claude Platform product.